While tidying an internal HTTP client, Marek finds two similar-looking Anthropic headers on the call that fetches a team's Claude Code configuration. He wants to know which one the call cannot work without before he refactors how headers are set.

The call is Get RBAC Group Claude Code Managed Settings, `GET /v1/organizations/claude_code/managed_settings/rbac_groups/{rbac_group_id}`, part of the Claude Code Managed Settings API, which is in beta for Claude Enterprise organizations only. On this endpoint `anthropic-version` is an optional string. `anthropic-beta` is different: it must carry `ce-claude-code-managed-settings-2026-10-06`, and a request that lacks it returns `404`.

A request that sends both uses these lines:

```
anthropic-version: 2026-10-21
anthropic-beta: ce-claude-code-managed-settings-2026-10-06
```

Marek can treat the first line as optional and must keep the second on every request, alongside an organization-level Admin API key with the `read:claude_code_managed_settings` scope.